The `otlp_resource_attributes` key, which adds custom resource attributes to the OpenTelemetry data that the Claude for M365 add-in sends to your collector, can be delivered through three channels: a manifest, ID token claims, or a bootstrap endpoint. It is ignored when users sign in with a Claude account. In that case the add-in gets its collector settings from the Claude admin console, or from the Enterprise Admin Console for members who sign in through that console.